Every build of the Claude Code plugin that Yusuf maintains ends up as a compressed archive on his team's file server. Testers download it, unpack it into a folder, and point Claude Code at the folder, which some of them get wrong.

Two releases removed those steps. Claude Code 2.1.128 (May 4, 2026) made `--plugin-dir` accept `.zip` plugin archives in addition to directories, so unpacking became unnecessary. Claude Code 2.1.129 (May 6, 2026) then added `--plugin-url <url>`, which fetches a plugin `.zip` archive from a URL.

```bash
claude --plugin-dir ./review-helper.zip
claude --plugin-url https://example.com/review-helper.zip
```

The first command suits an archive already on disk, and the second skips the download. `--plugin-url` fetches the plugin for the current session, so Yusuf's testers pass the flag each time they want to try a build.